`kind-quickstart.sh` is the local quickstart script for the Kubernetes tier of the Claude Agent SDK hosting cookbook. It is run from `hosting/kubernetes` with the API key exported:

```bash
cd hosting/kubernetes
export ANTHROPIC_API_KEY=sk-ant-...
./kind-quickstart.sh
```

The script builds the three images, loads them into a local `kind` cluster (Kubernetes running in Docker), applies every manifest, and port-forwards the gateway to `localhost:8080`. It also generates bearer tokens for two demo tenants, `alice` and `bob`, and prints them at the end.